**Worked example: a multi-turn document chat with message threads on the Claude API**

A user opens a conversation with scanned ledger pages and then asks a series of questions about them. Two kinds of repeated work slow the later turns on the Claude API.

The first is reprocessing. Prompt caching handles it by storing the prefix, the part of the prompt that repeats. The gain in time to first token increases with prefix size and with how many calls reuse the prefix, so a long conversation benefits. In a Claude Cookbook test from November 2, 2026, Haiku 5.5 at low effort with a system prompt of about 146,000 tokens began its second answer in 0.5s with caching, against 1.7s without (median of five runs).

The second is resending. Caching does nothing about the upload: the full conversation still travels with every call, to be validated and tokenized once more. Message threads remove that step by keeping the conversation server-side.

The Python dictionaries below show the fields that differ between calls. The opening call carries everything as usual and creates the thread:

```python
first = {"system": system, "messages": history, "thread": {"type": "create"}}
```

Each follow-up question carries only what is new, along with the ID of the response before it:

```python
later = {"messages": [new_message], "thread": {"type": "continue", "previous_message_id": previous.id}}
```

The `later` request omits the system prompt, the tools and all earlier turns, including the scanned pages. Here `previous` is the most recent response, so update it after each call.

The first call on a thread still uploads the whole conversation, so the saving appears from the second call onward. Threads also don't cache the prompt, so keep `cache_control` on every request.